The Jump connector lets Claude work with meeting and document content from Jump, an AI platform for advisors and financial professionals. Through it, Claude can list and search meetings by date or keyword and retrieve transcript snippets and AI-generated summaries. It can also run semantic search across meeting and document content, and look up contacts and meeting participants.